Anthropic's "Streaming thinking summaries" example addresses applications on the Claude API that stream responses and use thinking, the work Claude does before it answers. The pattern it demonstrates has two steps: put the summary of Claude's thinking on screen as it arrives, then show the answer. Users can therefore follow the reasoning while the response is still being generated. One caveat applies under adaptive thinking, where Claude determines per request whether to think: some turns in a conversation may contain no thinking to display.